An organization that manages workload identity federation rules through the Claude API can create a rule, list its rules, fetch one by ID, update it and archive it. It can also add a workspace to a rule, list the workspaces on a rule and remove one. These operations are in beta and take an `org:admin`-scoped OAuth access token instead of an Admin API key. Their paths all begin with the same prefix:

```
/v1/organizations/federation_rules
```